`claude-opus-4-6` is the oldest model that the CLAUDE.md of anthropics/claude-agent-sdk-python accepts for workflow steps that pass `--permission-mode auto` to the Claude Code action. The file says to use that model or a newer one. Its stated reason is that on an older model, Claude Code falls back to its default permission mode instead of using auto mode.